**Q: So the diagnostics-as-a-tool change in the support-desk example was kept but never merged in that run. Do I have that right?**

Yes. On 2026-10-09, in the as-tool example run in `anthropics/single-agent-loop-kit`, the person decided to keep variant `v1`, which calls the `diagnostics` subagent as a tool. Before deciding, they had tasks t01 and t10 rerun at 4 reps each, under the variant names `baseline-t01-t10` and `v1-t01-t10`. At their request, the old delegate route to `diagnostics` was left in the code, so the `as-tool-diagnostics` branch stayed exactly what was scored, commit 52251d4. The plan records that it was not merged to `main`.